High-risk actions in a financial system raise the question of how that system, "agentic or otherwise," can fail in a known safe state. A related planning task is working out which of an agent's actions need a human's authorization, either because of risk or because of regulation. Both recommendations close the discussion of real-time risk in Anthropic's October 30, 2025 article "Building AI agents for financial services," which calls such approval human-in-the-loop authorization.